On a dog-walking marketplace written in Ruby, a new hire stores the result of a finished Claude run in a variable called `reply` and treats it as a single message. The code misbehaves because the value holds several.

The cause is a difference between SDKs in the tool runner, the beta helper that executes Claude's tool calls and returns the results. Ruby's `runner.run_until_finished` gives back all messages from the run. Python's `until_done()`, PHP's `runUntilDone()`, C#'s `RunUntilDoneAsync()` and Go's `RunToCompletion(ctx)` each supply only the final message, with Go adding an error value. Ruby code should therefore handle a collection. With `runner` from `client.beta.messages.tool_runner(...)`:

```ruby
all_messages = runner.run_until_finished
all_messages.each { |msg| puts msg.content }
```

Logic translated from one of those other languages needs adjusting at this point, since `content` is read from each message in the collection.